After an upgrade to the newest major version of an Anthropic SDK, some requests written by older code can be rejected. The cause is API version `2026-10-21`, which those major versions send. This matters when adopting Claude Models on Google Cloud (Anthropic managed), because the guidance for its SDK clients, which are in beta, is to run each SDK's latest release.